Suppose a proposed change would make a Claude API workload cheaper but might also make its output less accurate. Such a change is not applied on the strength of the savings alone. Its effect on quality is measured first, shown next to the savings, and approved explicitly by the user before it goes in. This rule covers the tradeoff levers: budgets, effort, the choice of model, and architectures that combine several models. A silent swap of accuracy for cost is ruled out for all four.